# How to Retrieve a Recording Through the Zoom MCP Server

These steps follow the troubleshooting guide in the zoom-mcp skill of the partner-built Zoom plugin for Claude. They use two tools, `recordings_list` and `get_recording_resource`.

1. **Check the scopes on the access token.** Scopes are the named permissions that a token contains. The server requires `cloud_recording:read:list_user_recordings` for `recordings_list` and `cloud_recording:read:content` for `get_recording_resource`.

2. **Call `recordings_list` with its required arguments.** Calling it without them is one observed trigger for `Call handle error` (`-32603`). That error means the call was accepted at the protocol layer and the server then failed while handling it. If it appears, compare the call with the live schema returned by `tools/list`, add the missing arguments, and retry.

3. **Take the identifier from the listing.** When `get_recording_resource` cannot find its target, run `recordings_list` first and pass the identifier that the live listing flow returns. Avoid assuming that a scheduled meeting number is the same identifier that the recording flow uses.

4. **Send the token when downloading.** Resource URLs returned by the Zoom MCP server still require the bearer token, and a direct download without it returns `401`. Include this header when fetching the URL:

```
Authorization: Bearer YOUR_TOKEN
```

Each step has its own failure signature: a scope failure at step 1, `-32603` at step 2, a target that cannot be found at step 3, and `401` at step 4.